Whether to resend a token or throw it away is the choice a client faces when paging through a local session transcript fails in the Claude Platform Compliance API. Status and type do not settle it, since both cursor errors are 400 `invalid_request_error`. Sending the untouched `next_page` back to the issuing endpoint and session answers `The page parameter is not a valid cursor for this request.` Starting over with no `page` parameter answers `The page cursor has expired. Restart the walk without a page parameter; results will reflect the current retention boundary.` Both bodies come from `GET /v1/compliance/apps/sessions/local/{session_id}/messages`.